Sofia is finishing a pilot configuration for a marketing agency, where staff log in with the company identity provider and reach Amazon Bedrock through a proxy. She left the model list empty, expecting the app to find the available models by itself.

With identity provider sign-in for Amazon Bedrock (Claude Desktop 2.7032.0 or later), Claude Desktop on 3P doesn't discover models. The model IDs have to be listed in `inferenceModels`. In a `.mobileconfig` payload, the entry looks like this:

```xml
<key>inferenceModels</key>
<string>["us.anthropic.claude-sonnet-5"]</string>
```

The value `us.anthropic.claude-sonnet-5` is an Amazon Bedrock inference-profile ID. The list is optional with a bearer token or a credential helper, so a configuration that worked without it under those approaches needs it added when moving to identity provider sign-in.